Undisclosed sharing of training data was treated as a §5 violation in a March 2026 FTC matter, according to Anthropic's AI Governance Currency Watch (`references/currency-watch.md` in the `ai-governance-legal` plugin). The watch list, current as of May 2026, describes the FTC's §5 theory as expanding and gives this as its illustration. The case it names is *FTC v. Humor Rainbow/OkCupid*.